**Multiagent session (Claude Managed Agents, beta)**

A multiagent session is a single Claude Managed Agents session in which one agent, the coordinator, delegates work to other agents, called subagents. Delegation stays inside the session, and every participating agent shares the same container and filesystem. The coordinator and its subagents therefore work against one set of files: a file that a subagent writes sits on the filesystem that the coordinator also uses. The sharing covers the container and its files only, because each agent keeps a separate conversation history in its own thread.